**Restricting a connector's tools in Claude**

An admin who limits which of a connector's tools are available in Claude has no new procedure to learn. Anthropic's changelog says the way to restrict them carried over unchanged when it announced a larger capability, one in which a full tool opens inside Claude and Claude can make changes in it. That capability is the update to Claude's interactive connectors.